# Briefing: Bug Reports, Feedback and Data in Claude Code

**Subject.** This briefing covers how users of Claude Code, Anthropic's agentic coding tool, report problems, and what Anthropic says in the README of anthropics/claude-code about the data it collects and protects.

**Reporting channels.** Two routes exist for bug reports. The first is the `/bug` command, which reports an issue directly from within Claude Code. The second is a GitHub issue filed in the anthropics/claude-code repository at https://github.com/anthropics/claude-code/issues.

**What is collected.** Anthropic states that when people use Claude Code, it collects feedback. The README counts three things as feedback:

- usage data, such as code acceptance or rejections
- associated conversation data
- user feedback submitted via the `/bug` command

The `/bug` command thus appears in two roles. It is a way to report an issue, and what a user submits through it is also one of the categories of feedback that Anthropic collects.

**Stated safeguards.** Anthropic says it has implemented several safeguards to protect user data. Those it names are limited retention periods for sensitive information, restricted access to user session data, and clear policies against using feedback for model training.

**Governing documents.** For full details, Anthropic directs users to its Commercial Terms of Service (https://www.anthropic.com/legal/commercial-terms) and its Privacy Policy (https://www.anthropic.com/legal/privacy). On the question of how the data is used, the README refers to Anthropic's data usage policies.